# The `Resource` type in MCP

In the Model Context Protocol (MCP), a server tells clients about data it can supply by describing each item as a `Resource`. The 2026-07-28 schema defines this type as a known resource that the server is capable of reading. A server returns these objects in the `resources` array of its answer to `resources/list`.

Two string fields are mandatory: `uri`, which is the URI of the resource, and `name`. The remaining seven fields (`icons`, `title`, `description`, `mimeType`, `annotations`, `size` and `_meta`) may be left out.

A resource can have two labels because programs and people need different things. `name` is intended for programmatic or logical use. `title` is written for user interfaces and end users, and it should be understandable even to someone unfamiliar with the domain's terminology. When a resource has no `title`, the client should display `name`.

The `description` field explains what the resource represents. Clients can use it to improve the LLM's understanding of which resources are available, so it acts like a hint to the model.

`mimeType` states the MIME type when the server knows it, and `annotations` holds an `Annotations` object addressed to the client. Both appear in this description of a Markdown file:

```json
{
  "uri": "file:///project/README.md",
  "name": "README.md",
  "title": "Project Documentation",
  "mimeType": "text/markdown",
  "annotations": {
    "audience": ["user"],
    "priority": 0.8,
    "lastModified": "2025-01-12T15:00:58Z"
  }
}
```

A client listing this file should show "Project Documentation". Had the server omitted `title`, the label would be "README.md". The object has no `description`, `size`, `icons` or `_meta`, and it is still a valid `Resource`.